**`src/managed-agents.ts`, the bridge to Claude Managed Agents**

`src/managed-agents.ts` is the bridge between the chat surface and Claude Managed Agents in the Chat SDK quickstart (`managed-agents/chat-sdk` in anthropics/claude-quickstarts). It holds three parts: the turn loop, the token previews and the session ownership check. Token previews (`event_deltas`) let the analyst's reply stream token by token. They are gated per organization while the 2026-07-01 Managed Agents update rolls out, and without the gate replies arrive whole instead of streaming.